**A server log that leaves the deployment unexpectedly**

Your server might begin exporting its log after a move to self-hosted Claude Managed Agents 0.20.0 if headers and telemetry went unreviewed. The same omission might instead prevent startup or get MCP and model calls rejected. Search your configuration and environment ahead of the upgrade to see whether the review applies to you. It does if you export traces, or if you set `inference.headers` or `OTEL_LOGS_EXPORTER`.